**Review notes: correcting a summary of Anthropic's privacy stance**

A study group drafted three sentences about how Anthropic, the maker of Claude, approaches GDPR (the European Union's General Data Protection Regulation). Each sentence needed a correction.

*Draft: "Anthropic treats privacy as one topic and security as another."*

This reverses the position. Anthropic says that it approaches data privacy and security holistically, which means the two are handled together. The draft also omits the setting: Anthropic considers privacy laws and customer needs in the specific context of artificial intelligence and large language models.

*Draft: "Anthropic only handles personal data that consumers give it."*

That names one of two situations. Personal data may come directly from consumers, or Anthropic may act as a processor for its customers, meaning that it handles the data on their behalf.

*Draft: "The Privacy Policy is the one place where Anthropic explains its data handling."*

The list is incomplete. The Data Processing Addendum and the Help Center articles belong beside the Privacy Policy, and the three together cover both the consumer situation and the processor situation.

*Revised summary:* "Anthropic takes a holistic view of data privacy and security, framed by AI and large language models. Its Privacy Policy, Data Processing Addendum and Help Center articles explain how it handles personal data, whether the data comes directly from consumers or Anthropic acts as a processor for its customers."